# Decision guide: which Claude Agent SDK feature does your agent need?

These questions draw on "The chief of staff agent", a Claude Cookbook notebook published September 12, 2025. It uses the Python Claude Agent SDK with `claude-opus-5-5`.

**Do you want Claude Code's capabilities inside your own program?** Use the Claude Agent SDK, which the notebook's text refers to as the Claude Code SDK. It offers feature parity with Claude Code and exposes all of Claude Code's capabilities in a programmatic, headless manner, so people familiar with Claude Code will recognize the features.

**Should the agent start out already knowing your project?** Write a `CLAUDE.md` file. It acts as persistent memory and instructions, and Claude Code reads and incorporates it automatically when the agent is initialized, provided the file is in the project directory. It supplies guidance rather than hard constraints on data sources.

**Does the work exceed what the agent can do natively?** Reach for the Bash tool. Among other things, it runs Python scripts directly, which opens up procedural knowledge, complex computations, data analysis and other integrations. Typical cases are processing a data file, running a financial model, or producing a visualization. The notebook's toy examples include `financial_forecast.py`, which models ARR growth scenarios, and `decision_matrix.py`, which builds weighted decision matrices for strategic choices.

**Does the job span several domains?** Consider a multi-agent design. The notebook demonstrates one with subagents, hooks, output styles and plan mode. Its chief of staff agent coordinates specialized subagents such as `financial-analyst` and `recruiter`, pulls together insights from multiple sources, and gives the CEO executive summaries with actionable recommendations.